# Common parameters of nf-core/atacseq 2.1.2

The nf-core/atacseq reference in Anthropic's bio-research plugin (part of the anthropics/knowledge-work-plugins repository) presents a minimal command and a short list of common parameters. The minimal command is this:

```bash
nextflow run nf-core/atacseq -r 2.1.2 -profile docker \
    --input samplesheet.csv --outdir results --genome GRCh38 --read_length 50
```

Two of the common parameters appear in it. The first, `--genome`, has no default, and the reference lists `GRCh38`, `GRCh37` and `mm10` as its values. The second, `--read_length`, is the read length used to optimize MACS2, the tool that produces the pipeline's peak calls. Its default is 50, so the minimal command spells out the default value.

Peak shape depends on `--narrow_peak`. The default is true, which gives narrow peaks, and setting it to false gives broad peaks. A related parameter, `--min_reps_consensus`, sets the minimum number of replicates for consensus peaks, the peaks merged across replicates. It defaults to 1.

Mitochondrial reads are handled by a pair of parameters. The name of the mitochondrial chromosome is given by `--mito_name`, which defaults to chrM. Whether mitochondrial reads are kept is decided by `--keep_mito`, which defaults to false.

Differential accessibility analysis takes one more input. According to the plugin's reference, it uses a design CSV with the two columns `sample,condition`:

```csv
sample,condition
CONTROL,control
TREATMENT,treatment
```

The file is passed with `--deseq2_design design.csv`. A `deseq2/` folder appears in the results if that option is provided, and the minimal command above does not include it.